`ofBlocks()` and `ofString()` are two ways to build the `BetaToolResultBlockParam.Content` that a tool returns in the Claude Java SDK's beta tool runner. For prompt caching, `ofBlocks()` is the one to pick, since the `cacheControl` setting goes on an inner text block. Setting `cache_control` on the outer `tool_result` block, the wrapper that delivers a tool's output to Claude, is not currently supported by the Java runner.

```java
return BetaToolResultBlockParam.Content.ofBlocks(List.of(
    BetaToolResultBlockParam.Content.Block.ofText(
        BetaTextBlockParam.builder()
            .text(largeResult)
            .cacheControl(BetaCacheControlEphemeral.builder().build())
            .build())));
```